**`/status` in Claude Code on the Anthropic managed service**

`/status`, run at the Claude Code prompt, shows whether Claude Code is using Claude Models on Google Cloud (Anthropic managed). The `API provider` line should contain `on Google Cloud`, and the `GCP project` and `Workspace ID` lines should show the IDs saved in your settings file. After that, send a short prompt such as `Hello, Claude`. A reply confirms that your credentials and IAM role work.